Brex is a financial platform that combines global corporate cards, spend management, banking and travel. Anthropic's customer case study describes it as a medium-sized financial services company located in North America. According to that study, Brex integrates AI capabilities directly into its core product offerings using Claude in Amazon Bedrock, and Amazon Web Services (AWS) is listed as the partner.